**Comparison: where GREEN, YELLOW and RED NDAs go under triage-nda**

Anthropic's legal plugin, published in the knowledge-work-plugins repository, includes a skill named triage-nda that has Claude sort each non-disclosure agreement (NDA) into one of three classes. Each class carries its own routing.

| Class | Meaning | Routing |
|---|---|---|
| GREEN | Standard approval | Proceed to signature under standard delegation of authority. No counsel review is required. |
| YELLOW | Counsel review needed | Flag the specific issues for counsel, who can likely resolve them with minor redlines in a single review pass. |
| RED | Significant issues | Full legal review is required. Do not sign. The NDA needs negotiation, a counterproposal with the organization's standard form NDA, or rejection. |

YELLOW differs from RED in that a YELLOW agreement has one or more issues but is not fundamentally problematic. Its definition of confidential information might be broader than preferred without being unreasonable. Its term might run longer than standard while staying within market range, for example 5 years for the agreement term and 7 years for survival. It might lack one standard carveout (an exclusion from what is treated as confidential) that could be added without difficulty, or it might contain a residuals clause narrowly scoped to unaided memory.

One RED trigger concerns the nature of the whole document. When a paper presented as an NDA contains substantive commercial terms, exclusivity or other obligations beyond confidentiality, the skill treats it as not actually an NDA and classifies it RED.

A caution applies even to the GREEN path. The skill states that it does not provide legal advice and that all of its analysis should be reviewed by qualified legal professionals before being relied upon.